A timer that should start after the outgoing log line is written and stop before the response is logged has to sit inside the logger. The Anthropic SDK gives you that arrangement through middleware registration order: register the logging middleware first and the timing middleware second. Middleware is the SDK's hook for running code around each request, and an earlier one wraps a later one. The logger's "before" code opens the sequence, the timer's "before" and "after" code follow in turn, and the logger's "after" code closes it.